Claude Sonnet 3.5 was the model that moved Cursor, the AI coding platform, away from the other models it used by default early on. Co-founder Michael Truell told Anthropic that a couple of team members went deep on evaluating the models on the market through offline evals, internal dogfooding (using the product themselves) and A/B tests. They came back surprised. "Sonnet 3.5 was this big jump, and so we moved quickly on it," Truell said, calling it the start of a multi-year run of improvements with each model since.